A long system prompt that a Ruby application sends to the Claude API repeatedly can be cached. With the Anthropic Ruby SDK, write the prompt as an array of text blocks under `system_:`, find the final block, and add `cache_control: { type: "ephemeral" }` to that block's hash. When the array holds two blocks, as below, the second one gets the marker.

```ruby
client.messages.create(
  model: :"claude-opus-5-6",
  max_tokens: 16000,
  system_: [
    { type: "text", text: instructions },
    { type: "text", text: long_system_prompt, cache_control: { type: "ephemeral" } }
  ],
  messages: [{ role: "user", content: "Summarize the key points" }]
)
```